# Subagents and latency on the Claude API

An agent's latency depends partly on how many times it calls the model. An agent that needs five calls to answer pays the time to first token five times, plus the tool waits in between. One remedy is to run in parallel the calls that have to stay, and subagents are a way to do that.

A subagent is a helper that handles one piece of a main agent's task. With the Claude Messages API it is just another request with its own `messages` array. Two properties follow from that. The subagent sees the context that your code puts in its request, so anything it needs from the main conversation has to be passed along. Its answer is returned to the main agent, which uses it to continue.

The latency gain comes from independence. When a task splits into pieces that don't rely on each other's results, the requests can be sent together. They run in parallel, and the task waits for the slowest piece. Suppose three lookups take 2, 3 and 4 seconds: done one after another they take 9 seconds, and sent together they take about 4. A piece that needs another piece's answer is not independent and has to wait for it.

How subagents are set up depends on the product. A developer calling the Messages API directly builds each one as a separate request. Developers who build on the Agent SDK or on Claude Managed Agents can use the subagent support that each of those products has of its own.